The `roles[]` filter of List Invites (`GET /v1/organizations/invites`) in the Claude API accepts five values when the organization is a Console or API organization: `user`, `developer`, `billing`, `admin` and `claude_code_user`. The filter returns invites whose `role` equals one of the values given. Claude Enterprise organizations have a different list of accepted values, so this set applies only to the Console and API types.